**`status` outcomes for a tunnel test call**

`status` on an `mcp-proxy` `request completed` line holds your MCP server's response to a request through a Claude Enterprise MCP tunnel. Pick the line whose `request_host` equals the connector's hostname, then read it this way:

| Result | Meaning |
| --- | --- |
| `200` or `202` at the time of the request | The tunnel works |
| `401` before sign-in | Normal |
| Another status, or no line for the call | Find where the request failed |